Warp is a North American software startup and a Claude Platform customer. It is building what it calls an agentic development environment: a workbench for running, managing and scaling AI agents. The product is grounded in an open-source terminal that had over 60k GitHub stars according to Anthropic's customer case study on the company.